**Extending the prompt cache lifetime from 5 minutes to 1 hour in Foundry**

Prompt caching needs no setup when Claude Code runs through Microsoft Foundry: it is on automatically, with a default TTL (time to live) of 5 minutes. A 1-hour TTL is available on request, and the trade-off is that writes to the cache under that longer TTL carry a higher billing rate. The environment variable that asks for it is `ENABLE_PROMPT_CACHING_1H`, shown here in PowerShell:

```powershell
$env:ENABLE_PROMPT_CACHING_1H = "1"
```